**System prompt and tool definitions in customer-held EFS transcripts**

The system prompt and tool definitions of a platform are left out of the transcripts that an end customer receives when that customer holds the S3 bucket and KMS key for Enterprise Frontier Safeguards (EFS) on Amazon Bedrock. A platform here is a company serving Claude to its own customers. Because the customer's reviewers won't see the system prompt, the platform should not place content from the customer's users in it.